**Workshop facilitator's script: two sentences into two vectors with Voyage AI and Python**

*Opening.* Tell the room that an embedding is a list of numbers representing a text, and that today's embeddings come from Voyage AI by MongoDB, a third-party provider, because Anthropic does not offer an embedding model.

*Keys.* Each participant signs up for MongoDB Atlas or logs in. Walk them through their Atlas project: **AI Model APIs** in the navigation bar, then **Create model API key**, then a name for the key, then **Create**. This model API key is the credential for Voyage AI models.

*Terminal.* Put these two commands on the screen. Mention that Atlas keys need `voyageai` version 0.3.7 or later.

```bash
export VOYAGE_API_KEY="<your model API key>"
pip install -U voyageai
```

*Code.* Have everyone run this:

```python
import voyageai

vo = voyageai.Client()
texts = ["Sample text 1", "Sample text 2"]
result = vo.embed(texts, model="voyage-4", input_type="document")
print(result.embeddings[0])
print(result.embeddings[1])
```

*Ask the room: where did the key go?* The script never mentions it, because `voyageai.Client()` picks up `VOYAGE_API_KEY` automatically. The variable is only a convenience. Anyone who prefers to pass the key directly can write `voyageai.Client(api_key="<your model API key>")`.

*Ask the room: what was printed?* The returned object has an `embeddings` attribute, a list holding one vector for each input string. Two strings went in, so two vectors came out, and with `voyage-4` each of them has 1024 floating-point numbers.

*If someone asks about options,* say that `embed()` takes a few more arguments than the ones shown, and point to "Accessing Voyage AI models" in the MongoDB documentation.